**Sticky routing: which thread requests start it and which it affects**

Sticky routing belongs to server-side fallback on the Claude API. It begins when a create request for a message thread (beta), or a request with no `thread`, falls back. For about an hour, later create requests for that conversation that include `fallbacks` might go directly to the fallback model, with the requested model never tried. Those turns aren't stored, and every answered one resets the hour. Continue requests neither trigger the routing nor follow it. Organizations and workspaces that use zero data retention or customer-managed encryption keys aren't subject to it.